A team finishes configuring Workload Identity Federation on Claude Platform and then clears its old key by giving the variable an empty value. That cleanup can fall short. The Anthropic SDK resolves credentials in a ranked chain, and a blank variable can keep its place in that chain. The old key variables rank above federation and bypass it entirely when they are left behind. The correct step is to delete them from the environment, so that `ANTHROPIC_API_KEY` and `ANTHROPIC_AUTH_TOKEN` are unset, not blanked.